**Q: I'm moving from plain subagents to agent teams in Claude Code. Do teammates end up with the same trimmed-down tool set, or do they keep anything extra?**

They keep more. Claude Code narrows the tools a subagent inherits from the main conversation with two filters, one for every subagent and one for those running in the background. Teammates in agent teams additionally keep two groups of tools:

- **Task tools**: `TaskCreate`, `TaskGet`, `TaskList`, and `TaskUpdate`
- **Cron tools**: `CronCreate`, `CronDelete`, and `CronList`

There is one case where teammates have less. In a session where Claude reads web pages through the built-in `web-fetch` subagent, teammates have no `WebFetch` tool of their own.